A site reliability engineer wants her team's bot to post a notice in Zoom whenever a nightly backup job finishes. She has written the part that detects completion and now needs the call that actually delivers the message.

In the Zoom Chatbot API, a chatbot message is sent with the POST method on `/im/chat/messages`. The Zoom plugin for Claude lists this operation in its rest-api reference with the summary "Send Chatbot messages" and the operation ID `sendChatbot`. An operation ID is the name that identifies one operation in the OpenAPI document. Joined to the base URL, the request is:

```
POST https://api.zoom.us/v2/im/chat/messages
```

This path has no placeholder, unlike the edit and delete paths, which carry a `{message_id}`. Before implementing it, she should check the Zoom API Hub operation page for `sendChatbot` to find the exact scopes it requires.